**Flagging fabricated citations in a reference list**

Catching fabricated citations and supplying DOIs, the digital object identifiers of works, are both jobs that begin with a pasted bibliography in Claude. Each entry in the list is compared with an index that is described as covering more than 250 million scholarly works. This reference check is a capability claimed in the Claude marketplace listing for the OpenAlex connector, and the index used for the comparison is OpenAlex itself.